**`anthropic-*` headers and body fields: forwarding rule for Claude Code gateways**

`anthropic-*` request headers and request body fields should pass through a Claude Code gateway unchanged whenever the upstream uses the Anthropic format. Allowlisting only the ones visible today is the thing to avoid. A gateway pinned to an observed list removes the header or field of the next capability, and that capability breaks on the Claude Code release that introduces it. One exception exists: with a non-Anthropic upstream such as Amazon Bedrock or Google Cloud's Agent Platform, the gateway is responsible for bridging the schema difference.